`mcp-feedback`, one of four skills in the Unbounce Landing Page Builder plugin for Claude, records what a user has to say about the Unbounce MCP tools. The feedback can be a bug, praise, a feature request, confusion or anything else. According to the plugin's marketplace listing, the skill sends it straight to the team via the `submit_feedback` tool, with no copy/paste.